Sales wants a separate place to show customers the product, and Kwame has to provide it on the cluster his company already runs. That cluster is on Eksplane, an AWS/EKS platform, so the `add-environment` skill in the Eksplane plugin from the Claude marketplace fits the job. It adds an Eksplane environment to an existing cluster, and the types it names are `dev`, `staging`, `demo`, `test`, `sandbox`, `prod` and `<name>-recovery`. Kwame picks `demo`. The skill copies the environment's configuration and fills it in, gives the new environment state keys of its own, then checks it and previews it. The cluster must already exist; installing the platform is the job of the plugin's `setup` skill.